Three values are needed to send a Zoom Video SDK session on Linux to an RTMP endpoint: the RTMP URL, the stream key and the broadcast URL, passed in that order to `startLiveStream()`. That call should come only after `canStartLiveStream()` has returned `ZoomVideoSDKErrors_Success`. According to the video-sdk/linux skill in the partner-built Zoom plugin, both methods live on `IZoomVideoSDKLiveStreamHelper`, which an app gets by calling `getLiveStreamHelper()` on the SDK object.

```cpp
IZoomVideoSDKLiveStreamHelper* ls = video_sdk_obj->getLiveStreamHelper();
if (ls->canStartLiveStream() == ZoomVideoSDKErrors_Success) {
    ls->startLiveStream("rtmp://...", "stream-key", "broadcast-url");
}
```